**The Environment Resource in the Anthropic Terraform Provider**

The Anthropic Terraform provider manages an Anthropic organization and its Claude Managed Agents resources as code. It is public beta, pre-release software, and Anthropic warns that continued development may bring breaking changes that require updates to a configuration.

One resource type, `anthropic_beta_environment`, is the unified Environment resource for both cloud and self-hosted environments. A declaration needs only `name`, a human-readable string. Six further arguments are optional: `betas`, `config`, `deletion_protection`, `description`, `metadata` and `scope`. Of these, `metadata` is a map of string key-value pairs that the user supplies.

The environment type is expressed inside `config`, which has two optional members. The `cloud` member accepts `networking` and `packages`. The `self_hosted` member has no documented nested attributes.

Visibility is set by `scope`. The value "organization" makes the environment visible to all accounts, and "account" restricts it to the owning account. API organizations support only "organization", and "account" is rejected for them. When `scope` is not specified, the default depends on the organization type.

Four attributes are read-only. The `id` is the environment identifier, which looks like 'env_...'. The other three are RFC 3339 timestamps: `created_at` records when the environment was created, `updated_at` when it was last updated, and `archived_at` when it was archived. For an environment that is not archived, `archived_at` is null.